No account turns up for a cyclist who has just signed in with Claude while adding a route mapping service's connector: neither the `sub` identifier nor the email address matches anyone. The developer's instinct is to insert a user row immediately.

Signing in with Claude, a beta service that might not be suitable for production use, puts a step before that. When the person has no account with the product, the developer presents their privacy policy and their own terms, and creates the account after that.

The same service should think ahead about this cyclist's future logins. People who signed up with Claude have no password with the product, so they come back through the Claude sign-in button on the login page. The developer should also plan for people who lose access to Claude.